Claude Code followed the conventions in a project's `AGENTS.md` until Felix, a backend developer, added a small `CLAUDE.local.md` with personal notes. After that, the conventions seemed forgotten.

This is the default file selection at work. Claude Code (v2.1.277 or later, for reading `AGENTS.md` directly) chooses as follows:

* With an `AGENTS.md` and no `CLAUDE.md` or `CLAUDE.local.md` in the working directory or above it, Claude reads `AGENTS.md`.
* With an `AGENTS.md` plus either of those files there, Claude reads the `CLAUDE.md` files only.
* With a `CLAUDE.md` that already imports `AGENTS.md`, Claude reads `CLAUDE.md`, and the import brings `AGENTS.md` along.

Felix's new file moved him from the first case to the second. To keep it and still load `AGENTS.md`, he can type `/config` and set **Project instructions** to `claude-md-and-agents-md`.